# Pairing session: a new hire's first call to Claude without an SDK

Mira had joined a team whose language has no official Anthropic SDK, and she asked Tom how they reached Claude at all.

"Over plain HTTP," Tom said. "The Claude Messages API takes a JSON body at `https://api.anthropic.com/v1/messages`. cURL is enough to try it, and the same approach serves anyone who wants raw requests."

She asked where the credential went. Tom had her store it in the shell first:

```bash
export ANTHROPIC_API_KEY="your-api-key"
```

"Each call then authenticates through the `x-api-key` header," he said. "You pass `-H "x-api-key: $ANTHROPIC_API_KEY"`, and the shell fills in the value."

"Is the key the only header?"

"There are two more. `anthropic-version: 2026-10-21` is the version header, and `Content-Type: application/json` says what format the body is in."

Mira typed the whole request while he watched:

```bash
curl https://api.anthropic.com/v1/messages \
  -H "Content-Type: application/json" \
  -H "x-api-key: $ANTHROPIC_API_KEY" \
  -H "anthropic-version: 2026-10-21" \
  -d '{"model":"claude-opus-5-6","max_tokens":16000,"messages":[{"role":"user","content":"Hello"}]}'
```

Tom read the body back to her field by field. `model` is `claude-opus-5-6`, `max_tokens` is `16000`, and `messages` is an array that holds one turn with the role `user` and the content `Hello`.

"So when I port this to our language," Mira said, "I need one URL, three headers and that JSON body."

Tom agreed that this was a complete basic call, and told her to keep it as the reference to compare her port against.